**`data`, `has_more`, and `next_page` in an attachment listing**

`data`, `has_more`, and `next_page` are the top-level fields that List project attachments returns in the Claude Enterprise Compliance API. In this sample response, both entries have `id`, `created_at`, `filename`, `mime_type`, and `type`, while only the `project_file` adds `size_bytes` and `md5`.

```json
{
  "data": [
    {
      "id": "claude_file_01UaT9wBcDfGhJkLmNpQrSv7",
      "created_at": "2026-04-10T08:09:10Z",
      "filename": "dashboard_mockup_v1.pdf",
      "mime_type": "application/pdf",
      "size_bytes": 482133,
      "md5": "56367e4d2705cc9c025ad07424e944f0",
      "type": "project_file"
    },
    {
      "id": "claude_proj_doc_01YnT8sBcWvUtXzQpMkRfDgH",
      "created_at": "2026-04-10T08:09:11Z",
      "filename": "requirements.md",
      "mime_type": "text/plain",
      "type": "project_doc"
    }
  ],
  "has_more": false,
  "next_page": null
}
```